`skills/oauth/references/classic-scopes.md` is a reference file in the `oauth` skill of the partner-built Zoom plugin for Claude, kept in the GitHub repository anthropics/knowledge-work-plugins under `partner-built/zoom-plugin`. Titled "Classic OAuth Scopes", it lists Zoom's classic OAuth scopes under headings such as Account, Billing, Calendar, Contacts and Dashboard. Every scope has a short description followed by its associated APIs. The file credits its content to Zoom's developer documentation at https://developers.zoom.us/docs/integrations/oauth-scopes/.